**Q: 404s on flagged message reads. What order do I troubleshoot in?**

Begin the same way regardless of scale: check your Safety Cases API requests against the limits on message reads, then try again later. When only some reads fail, the 404 can be temporary.

What follows depends on how widespread the error is:

* **Every read keeps returning 404:** contact your Anthropic account team. On Claude Platform, first confirm that you're sending an access token for flagged messages, because a Developer API key returns this error.
* **A particular message stays unreadable:** investigate it another way, using its Transcript if the workspace has a Case bucket, or your own logs if no Transcript exists.